**Workload Identity Federation, OAuth and auth profiles in C#**

Three client authentication options were added together to the Amazon Bedrock package of the Anthropic C# SDK: interactive OAuth, auth profiles and Workload Identity Federation. They were reported on 2026-05-05. The version that carried them was Anthropic.Bedrock 0.7.0, so releases up to 0.6.0 (2026-04-23) predate them.